**Worked example: from a Sentry event ID to the crash site**

The `sentry-api` skill in Anthropic's claude-tag-plugins repository includes a reference for the Sentry REST API. This example follows it for an organization whose slug (its string name in URLs) is `acme`, starting from an event's 32-hex-character ID.

Organizations and projects appear in Sentry URLs by slug, while issues, events, rules and members are addressed by numeric or hex ID. The endpoint for a single event sits under a project path, so the first step is to find which project the event belongs to.

**Step 1: resolve the ID.** This call maps an event ID to its project and issue:

```
GET /api/0/organizations/acme/eventids/{event_id}/
```

**Step 2: fetch the full payload.** If the project is `backend`:

```
GET /api/0/projects/acme/backend/events/{event_id}/
```

The response includes `entries[]` (exception, breadcrumbs, request, threads), `tags`, `contexts` and `sdk`. Leaving off the event ID gives the project's raw event stream at `/api/0/projects/acme/backend/events/`, which takes `full=true`.

**Step 3: find the exception.** `entries[]` is a list of typed sections, and the exception section has this shape:

```json
{"type": "exception", "data": {"values": [
  {"type": "ValueError", "value": "...", "module": "...",
   "stacktrace": {"frames": [{"filename","function","lineNo","colNo","context","vars","inApp"}, ...]}}
]}}
```

**Step 4: read the last frame.** Frames run from outermost to innermost, so the crash site is `frames[-1]`. The first frame is the outermost one.

The skill's reference treats values taken from events as untrusted. A follow-up query or body that uses them should be built with `jq`, never by retyping them into a command.